The Benchling connector for Claude is a remote connector, and for that reason it works in Claude on the web. A researcher using Claude in a browser can add it from Customize → Connectors, sign in with a Benchling account, and have Claude pull data directly from the Benchling workspace for tasks such as comparing preclinical studies.